**Admin help desk: "Can I switch this off?" for data outside a CMEK key**

Administrators of Claude Platform organizations with customer-managed encryption keys (CMEK) may ask what control they have over data that Anthropic's key encrypts. The general rule is that features storing such data stay available, and some of them can be turned off in **Settings**. Four tickets show how the answer varies.

**Ticket: remove the Feedback option from the Claude Console.** No setting does this. Members decide for themselves whether to send ratings and comments with **Feedback**, and what they send is under Anthropic's key.

**Ticket: stop Claude Code telemetry on machines that use our proxy.** An environment variable handles this one. When Claude Code connects through an LLM gateway or proxy, meaning a custom `ANTHROPIC_BASE_URL`, its operational telemetry is outside CMEK. This line turns the telemetry off:

```bash
export DISABLE_TELEMETRY=1
```

**Ticket: protect what our app writes to user profiles.** The customer's key doesn't reach profile fields such as `name` and `metadata`. The control lies in what the app writes: sensitive personal data should not be stored in profile `metadata`.

**Ticket: confirm what else about our people and records is outside our key.** Account data for users in the organization uses Anthropic's key, and it includes names, email addresses, and profile pictures. Anthropic can also preserve specific records in three narrow cases, and those preserved records are encrypted with Anthropic's key as well.